**How Anthropic organizes prompting advice for Claude**

Anthropic's "Prompting best practices" is the prompt engineering reference for current Claude models, a group that includes Claude 4.6 and later models as well as Claude Haiku 4.5. It has three parts. Model-specific guidance covers places where one model behaves differently and says what to change in a prompt. General techniques span general principles, output and formatting, tool use, thinking, agentic systems and capability-specific tips. Migration considerations describe what to change in prompts written for earlier model generations.

The general techniques hold for current Claude models unless a technique names a particular model. When a model is named, read the technique as a measurement taken on that model. Before carrying it over to a different model, test it against your own evaluations.

Eleven guides cover individual models:

- Claude Fable 5.2, Claude Fable 5.1 and Claude Fable 5
- Claude Sonnet 5.6, Claude Sonnet 5.5 and Claude Sonnet 5
- Claude Opus 5.6, Claude Opus 5.5, Claude Opus 5 and Claude Opus 4.8
- Claude Haiku 5.5

The three Fable guides do double duty. The Fable 5.2 guide also serves Claude Mythos 5.2, the Fable 5.1 guide serves Claude Mythos 5.1, and the Fable 5 guide serves Claude Mythos 5.

The recommended reading order starts with the guide for the model you are using and then moves to the general techniques. A developer building on Claude Mythos 5.1, for instance, begins with "Prompting Claude Fable 5.1" and reads the general principles afterward.